The `cma-sandboxes` Helm chart, which installs self-hosted Claude Managed Agents sandboxes on Kubernetes, has Helm validate the settings file before anything is sent to the cluster. On a problem, Helm stops and names the setting to fix. Refused are: a setting the chart does not know, including a misspelled one; a missing `platform`; an empty `image.registry`; one image's digest without the other's; an `egress.cmaServer` naming no location or several; and an empty `egress.clusterCIDRs` unless `egress.clusterIsPrivate` is `true`. With `egress.mode: fqdnGke`, that list may stay empty.